**Why the Python SDK may need a separate Claude Code install**

The Claude Code CLI is normally bundled with the Claude Agent SDK for Python, but in one situation the SDK relies on a copy installed separately, which can be set up this way:

```bash
curl -fsSL https://claude.ai/install.sh | bash
```

The situation arises when the wheel for a platform was over PyPI's per-file limit and was therefore dropped from the release. Running `pip install` on that platform then fetches a package without the bundled CLI: the source distribution, or sdist, of `claude-agent-sdk`.